Unauthorized commitments and product roadmap details that shouldn't be shared externally are two things Claude is told to look for and exclude from a customer reply before showing it. The same review confirms that earlier conversations are referenced accurately, that next steps and their ownership are clear, and that the tone fits both the situation and the relationship. These items are on the quality checklist in step four of /draft-response, a skill in Anthropic's customer-support plugin.